During storms, customers of a regional electric utility ask two things at once: how to stay safe near a downed line, and when their street gets power back. The safety leaflet never changes, while restoration times come from a live lookup. The developer wonders whether one answer can credit both.

Search results in the Claude Messages API allow this. A `search_result` block is a piece of your own content with a `source` and a `title` that Claude can cite. The leaflet goes directly into the user message as a pre-fetched block, and the outage tool returns its finding as another block inside a `tool_result`. A supported model such as `claude-opus-5-6` can then cite either one within the same response.

Citations are off by default, so set `"citations": {"enabled": true}` on every block. Managed Agents differs: it accepts `search_result` blocks only in tool results.